A connected folder, in Claude Desktop, is a folder on your computer that you have made available to a Claude session. When that session runs in the cloud, Claude reaches the folder by its location. A rename changes the location and so does a move, and after either one Claude no longer finds the folder where it was connected. On a Mac with macOS 14 or later, Claude Desktop can in many cases find the new location and ask whether to keep the folder connected.